**Q: I'm new to Claude Code Projects. My Payments API project already figured out retry logic, and I'd love my other project to look at it. Do I have to copy everything over?**

You don't. On Pro, Max, and Ultra plans, Claude Code Projects (public beta) lets Claude read another of your projects. In the conversation of the project you're working in, name the other project and say what you need, for example: "Check my Payments API project for how it handles retries". Claude then asks for access.

Know what **Always allow** does before you pick it. It turns on the Payments API project's **Let Claude access this project from elsewhere** setting, so Claude in all your other projects, not only the one that asked, can access it until you turn that setting off.